The `apply` skill in the LaunchDarkly plugin for Claude applies LaunchDarkly SDK onboarding to a project. It installs the dependency (or a dual-SDK pair), configures env and secrets with consent, adds init at the entrypoint or entrypoints, and verifies that the code compiles. The skill is nested under `sdk-install`, and the step that comes after it is `run`.